`BetaManagedAgentsAgentToolUseEvent` is what the Anthropic Go SDK (beta namespace) delivers on a Claude Managed Agents session stream when the agent uses a tool. The `Name` field on this event identifies that tool. After a type switch on `AsAny()` selects the case, `event.Name` can be printed as a progress line between pieces of the agent's text.

```go
switch event := current.AsAny().(type) {
case anthropic.BetaManagedAgentsAgentToolUseEvent:
    fmt.Printf("\n[Using tool: %s]\n", event.Name)
}
```

Here `current` is the value returned by `stream.Current()`.